Web search without dynamic filtering is still an option on the Claude API. Dynamic filtering means that Claude runs code to filter search results ahead of the context window, and it comes with web search versions from `web_search_20260209` onward on Claude 4.6 and later models. The previous tool version, which searches the web without that step, is `web_search_20250305`.